**Details that mention "a command that would run by itself"**

`Claude Code wasn't started, because this session's file on the host couldn't be checked, can be changed by another user, or holds a command that would run by itself.` is the details text that Claude Desktop shows in a resumed SSH remote session. It comes from a repeated check: at the first message, Claude Desktop checks the session's files again, and it refuses a file that records a deferred tool call.